Scheduled runs of Anthropic's knowledge-work-plugins sales plugin, such as a morning briefing or a weekly deal signals digest, come with specific advice for admins. The plugin's README says to set send, post and write tools to **ask**, one of the three connector permission settings along with allow and block. The aim is that nothing goes out or changes without a person approving it.